**`ToolError` in computer toolset drivers**

`ToolError` lets a tool in the beta computer toolset of the Claude Python and TypeScript SDKs fail with text that you wrote. Catch exceptions inside your tools, then raise `ToolError` in Python or throw it in TypeScript. This matters because the SDK does not hide local paths in a computer tool's error text or in the text a tool returns. Claude reads both, cut at 4,096 characters.